`@claude steward` starts PR Steward, the Claude agent that works on GitHub pull requests, and `@claude steward stop` or `@claude unwatch` stops it. Each command goes at the start of a top-level comment on an open pull request. `@claude babysit`, `@claude watch`, `@claude babysit stop` and `@claude watch stop` are other spellings of the start and stop commands. Using any of them requires write access to the repository.